A product manager at a recruiting startup asks for a dashboard tile showing how each agent session was evaluated against its goals. The developer spots a promising list in the session response, wires it up, and finds it empty for every new session.

Nothing is misconfigured. The list is `outcome_evaluations`, which holds per-outcome evaluation state on a Claude Managed Agents session. Amazon Bedrock does not support outcomes, so in the session object returned by the beta Create Session endpoint (`POST /anthropic/v1/sessions`) the list is empty unless the session already holds one:

```json
{ "outcome_evaluations": [] }
```

The developer should not build the tile on this field for Bedrock sessions. Parsing code should treat the empty array as normal while still tolerating an entry.